In a plant-care app, people chat in text for a while and then upload a photo of a yellowing leaf. The developer sees the photo message fail with a 404 seconds after the previous reply, far too soon for anything to have timed out.

The app uses message threads (beta) on the Claude Messages API, and expiry is only one cause of `thread_not_found`. The error also appears when the new messages add something that the stored conversation can't take, and the first image in a conversation that had none is one example. Another cause is that the API didn't store the previous turn, for instance when a fallback model wrote it or when it ended in a tool call cut off by `max_tokens`.

The response doesn't say which cause applied. She recovers by sending the full conversation, photo included, in a new create request with `system` and `tools`.